**Q: I assumed the LSEG plugin's `/analyze-option-vol` just makes one pricing call and prints the result. Is that all it does?**

No, pricing is only the fourth of six steps. The command, part of the LSEG Financial Analytics Plugin in Anthropic's anthropics/financial-services repository, defines this workflow:

1. Gather input, including the underlying asset.
2. Generate the volatility surface.
3. Discover option templates, meaning the types, expiries and strikes available.
4. Price the option.
5. Compute realized volatility from historical prices.
6. Synthesize the report.

The first step collects details from the user, and the last assembles the findings. Each of the four steps in between calls an LSEG tool, so the surface and the template list are already in hand when the option is priced.